There are two ways to build a typed user message in Claude API Ruby SDK v2, the release for API version `2026-10-21`. One names the role's class and omits the role:

```ruby
Anthropic::UserMessageParam.new(content: "Hello, Claude")
```

The other passes `role: :user` along with `content:` to the union's constructor, which picks that same class. This constructor raises `ArgumentError` if `role:` is absent or outside the three roles, and it wants keywords, so a stored hash goes in as `**hash`. The constructor is `Anthropic::MessageParam.new`, called as `MessageParam.new(**hash)` in the hash case.